A memory activity attributed to a user in the Claude Compliance API Activity Feed was not always that user's doing. Before September 28, 2026, Anthropic's bulk migration off the legacy memory experience produced activities with a `user_actor` for the memory's owner, and those records were never relabeled. Migration activities recorded from that date onward pointed to the system instead. They carried a `system_actor`, and its `service` value was `memory-migration`.